**If the Claude Tag API can't change a particular Bundle, where do I edit its repos?**

In claude.ai. Some Claude Tag Bundles can't be changed through the API, and for those claude.ai is the only place to make edits, including edits to their GitHub repositories.

For background, a Bundle can give Claude access to GitHub repositories wherever it's attached in Slack, through a write access list and a read-only list. The Claude Tag API, in beta and available to Claude Enterprise organizations only, lets you manage those lists from your own systems, but it doesn't cover every Bundle. If you automate repository grants, plan a manual step in claude.ai for the Bundles that it can't change. claude.ai is also the suggested route for a one-time change to a Bundle.